**What a Claude Managed Agents cloud sandbox is**

Claude Managed Agents is a beta feature, used with the beta header `managed-agents-2026-04-01`. It is offered in beta on three platforms: the Claude API, Claude Platform on AWS, and Claude Models on Google Cloud (Anthropic managed).

In a `cloud` environment, the agent works inside a cloud sandbox: an isolated Linux container on infrastructure that Anthropic manages. The container arrives with programming languages, databases and utilities already installed, so the agent can begin using them at once and skip any installation step. A self-hosted sandbox is the other arrangement. It runs on your own infrastructure and contains whatever your worker provides, so the cloud inventory and specifications do not describe it.

The cloud machine has these properties:

| Property | Value |
| --- | --- |
| Operating system | Ubuntu 24.04 LTS |
| Architecture | x86_64 (amd64) |
| Memory | Up to 8 GB |
| Disk space | Up to 10 GB |
| Network | `unrestricted` or `limited` |

Network access is a setting on each environment, so two environments can use different modes.

Data retention follows its own rule. Managed Agents is not eligible for zero data retention (ZDR), with one exception: self-hosted Managed Agents under Legacy ZDR. A session is a stateful resource, and its transcript persists until you delete it.